A developer is forecasting monthly spend for a tool that answers questions about charts in scientific papers, built on Claude Managed Agents. He plans to borrow Anthropic's per-chart prices but worries that the time spent in the cloud execution environment is a large cost missing from them.

That environment is the sandbox, and its time is indeed left out of Anthropic's costs for Chartography, the chart-reading benchmark it ran on Managed Agents with the standard cloud sandbox. The omitted amount was small: sandbox time added less than 1% to the August 2026 runs. A figure from those runs, such as $0.47 USD a chart for the Claude Opus 5 executor with a Claude Fable 5.1 advisor, is therefore close to the full cost. He can list sandbox time as a separate line and check its share on his own sessions.